Opting a single Claude tool out of the Anthropic Java SDK's default schema check calls for imports from two different packages. The request builder comes from the beta class `com.anthropic.models.beta.messages.MessageCreateParams`. The switch itself comes from `com.anthropic.core` and is named `JsonSchemaLocalValidation`. Because the value travels in the same `addTool()` call as the tool class, the choice is made tool by tool, here for an application class called `GetWeather`:

```java
MessageCreateParams.builder()
    .model(Model.CLAUDE_OPUS_5_6)
    .maxTokens(2048)
    .addTool(GetWeather.class, JsonSchemaLocalValidation.NO)
```